**Which log confirms an environment key mismatch?**

*Kubernetes, self-hosted Claude Managed Agents, restored database. `helm upgrade` fails with servers ready. I want proof first.*

Read the log of the Job that checks the environment's key against the database. You need two terminals. In the second, store the server's Deployment name:

```bash
server=$(kubectl -n cma-server get deployment -l anthropic.com/role=server -o jsonpath='{.items[*].metadata.name}')
```

In the first terminal, run the server's `helm upgrade` again. While Helm is waiting, run this in the second:

```bash
kubectl -n cma-server logs job/$server-environment-<environment-name>
```

Replace `<environment-name>` with a name listed under `environments` in your server values file. The line `Secret {namespace}/{name} records key {key}` is the confirmation you're after. Anything else is a separate error, which you fix without deleting the Secret.